**Which kinds of support tickets should I expect a Claude classifier to get wrong, and what do I do about them?**

Anthropic's ticket routing guide, whose examples run on `claude-haiku-5-5`, names three edge cases where Claude might misclassify a ticket:

* The customer makes an implicit request, stating a need indirectly.
* The customer expresses dissatisfaction, and the emotion gets priority over the intent.
* The customer raises multiple issues at once, which obscures the primary concern.

The remedy to consider is the same in outline for all three: put explicit instructions or examples in the prompt that show how Claude should handle the case. The list isn't exhaustive. Other edge cases might be unique to your situation, and they deserve the same treatment in your Claude API prompt.